**Filling out an identity provider form for Claude sign-in. It wants the token URL, grant types, and client auth method. Values?**

For signing in with Claude (beta), the discovery document gives these:

| Field | Value |
| --- | --- |
| `token_endpoint` | `https://auth.claude.com/v1/oauth/token` |
| `grant_types_supported` | `authorization_code`, `refresh_token` |
| `token_endpoint_auth_methods_supported` | `private_key_jwt`, `client_secret_post`, `none` |

Only those two grant types and three client authentication methods are listed, so pick from them. The `refresh_token` grant matters only if the sign-in included the `offline_access` scope, because the token response returns a refresh token only in that case. A public client sends just `client_id` and no client assertion. Endpoints and parameters can change during the beta.